When the Zoom Video SDK for Windows reports 3001, the code is Session_Join_Failed. Next in sequence are Session_No_Rights (3002), Session_Already_In_Progress (3003) and Session_Dont_Support_SessionType (3004). Connection states account for 3005, Session_Reconnecting, and 3006, Session_Disconnecting, followed by Session_Not_Started at 3007. The password codes are Session_Need_Password (3008) and Session_Password_Wrong (3009). Session_Remote_DB_Error is 3010 and Session_Invalid_Param is 3011. With the prefix `ZoomVideoSDKErrors_` added, these are the 3000+ session errors of the `ZoomVideoSDKErrors` enum, as recorded by the partner-built Zoom plugin in anthropics/knowledge-work-plugins.